`checkSABSupport()` appears in the HD video resolution guide of the Zoom plugin for Claude and tests whether SharedArrayBuffer (SAB) is usable for Zoom HD video. It returns false if `SharedArrayBuffer` is undefined, warning that HD features are limited. It also returns false if `crossOriginIsolated` is not true, warning that SAB may not work.

```javascript
function checkSABSupport() {
  if (typeof SharedArrayBuffer === 'undefined') {
    console.warn('SharedArrayBuffer not available - HD features limited');
    return false;
  }
  
  // Check if cross-origin isolated
  if (!crossOriginIsolated) {
    console.warn('Not cross-origin isolated - SAB may not work');
    return false;
  }
  
  return true;
}
```